`DeletionPolicy: RetainExceptOnCreate` and `UpdateReplacePolicy: Retain` are set on both the KMS key and the S3 bucket in the Enterprise Frontier Safeguards (EFS) CloudFormation storage template:

```yaml
RetentionBucket:
  Type: AWS::S3::Bucket
  DeletionPolicy: RetainExceptOnCreate
  UpdateReplacePolicy: Retain
```

Deleting the stack ends Anthropic's access, yet the bucket, its policy, its lifecycle rules and the key all stay in the account. Retained data remains until the customer deletes it. Read "Stop using your bucket" in Anthropic's documentation before removing the stack.